**How can I tell whether an eval for a Claude app is sound, and at what point in the project do I ask?**

A healthy eval passes checks in five areas: task design, harness design, metrics hygiene, grader design, and whether it can detect the change you are testing, such as a model migration or a prompt rewrite.

Those checks apply at three moments. While building, treat them as construction requirements that the runner, the grader and the case set meet by default. When someone hands you an existing eval, use them to verify it. Then, before the first full paid pass over all the cases, run them once more against what you built. Keep them in view from the very start, before you even scope what is being evaluated.